The lead of a backend team at a logistics firm has heard colleagues argue over whether setting up their coding assistant for a codebase is worth the hours. He wants to see a side-by-side comparison before asking his team to spend the time.

A hands-on comparison of that kind is what the Code with Claude session "How we Claude Code" describes. Participants take a real repository and configure Claude Code for it the way Anthropic does internally. Four kinds of setup are named: project context files, custom commands, hooks, and subagents. Once the repository is configured, participants run the same task twice, once stock (without that configuration) and once tuned (with it). Because the task stays the same, they can, in the words of the session description, "see the difference for yourself." The session is presented as a look at how Anthropic engineers actually use Claude Code day to day.